Requests such as "show me pentest findings" or "get m365 threats" are everyday phrasings that name a source of threats informally. Queries of this kind against a Defense.com portal are handled in Claude through source type aliases, meaning alternative names for source types. The figure of 200+ supported aliases is the claim of the Claude marketplace listing for the plugin involved, Defense.com Threat Analysis.